After the parts of a support prompt have been written one at a time, they are merged into a single string to use as the prompt for Claude. Anthropic's Python chatbot example for the Claude API joins them with a space as the separator. Its order is fixed company and product facts, then example conversations, then dos and don'ts. The result is assigned to `TASK_SPECIFIC_INSTRUCTIONS`.

```python
TASK_SPECIFIC_INSTRUCTIONS = " ".join([STATIC_GREETINGS_AND_GENERAL, STATIC_CAR_INSURANCE, STATIC_ELECTRIC_CAR_INSURANCE, EXAMPLES, ADDITIONAL_GUARDRAILS])
```